Asking "are you sure?" would repeat a decision the user has already made when they pick an action for a reconciliation gap in the dashboard. For that reason, a prompt copied from the HTML gap dashboard and pasted into the Claude chat is meant to be acted on at once: Claude is instructed to run the corresponding mutation without seeking extra confirmation. This copy-and-paste trigger is how tres-recon-gaps, a skill in the TRES Finance plugin for Claude Code, carries out its actions.